Testing a Claude Code plugin before it is published doesn't require installing it. An author can start `claude` with a flag that makes the plugin available for that one session only. Two repeatable flags do this: `--plugin-dir` for a local path and `--plugin-url` for a `.zip` archive at a URL. Neither works where an organization has set the managed `disableSideloadFlags` setting to reject them.